**Is there a way for my Managed Agents agent to get a second opinion from another model while it works?**

Yes, give it an advisor. In Claude Managed Agents (beta), an advisor is a model that the session's primary thread can turn to in the middle of a turn for strategic guidance. Typical uses are planning an approach, getting past an obstacle, and reviewing work before finishing.

The feature is off unless you enable it. Inside the agent's `multiagent` block, `advisor` takes an object with exactly two fields, `type` and `model`:

```json
{
  "multiagent": {
    "type": "multiagent_20261001",
    "advisor": { "type": "enabled", "model": "claude-opus-5-6" }
  }
}
```

Advisor models and this block type are not available on Amazon Bedrock.